Values like `iTerm.app`, `tmux` and `vscode` show up in Claude Code Analytics API data to indicate the surroundings in which Claude Code ran. A report that breaks down lines of code or commits by environment can group the daily records on this value. The dimension that holds it is `terminal_type`, defined as the type of terminal or environment where Claude Code was used. Those three strings are only examples, so grouping logic should not assume they are the complete set.